**What carries over when Claude Tag is reinstalled on a Grid**

Admins on Slack Enterprise Grid who need to restore the Claude app usually want to keep two things: their existing settings and the pairing with their Claude organization. Both are kept if the current app is left in place, and an ordinary answer to an `@Claude` mention then confirms that nothing more is required. An answer saying the workspace isn't set up is the exception and calls for pairing again. The approach that preserves Claude Tag's settings is to reinstall over the existing app, never uninstalling it beforehand.